**A file fallback when the clipboard write doesn't arrive**

Over SSH, for example, text copied in Claude Code may never land on your clipboard because the write doesn't reach your terminal. The text is still available in a file: the `/copy` command writes out what it copied and prints the path so you can find it. The same command helps when you need only one code block from a long reply, because `/copy` can copy that block instead of the full response.